**I thought multi-camera streams were reported through `onCameraListChanged` along with the other device events in the Zoom Video SDK for Windows. Aren't they?**

They aren't. In the Zoom plugin's Windows reference for `IZoomVideoSDKDelegate`, multi-camera streams have their own callback, `onMultiCameraStreamStatusChanged`, which passes an `IZoomVideoSDKRawDataPipe*`. `onCameraListChanged` fires when the camera list changes and sits with the other device callbacks: `onMicSpeakerVolumeChanged`, `onAudioDeviceStatusChanged`, `onTestMicStatusChanged` and `onSelectedAudioDeviceChanged`. Other small groups are separate too. File transfer uses `onSendFileStatus` and `onReceiveFileStatus`, phone events use `onInviteByPhoneStatus` and `onCalloutJoinSuccess`, and CRC devices use `onCallCRCDeviceStatusChanged`.

```cpp
void onMultiCameraStreamStatusChanged(ZoomVideoSDKMultiCameraStreamStatus status,
                                      IZoomVideoSDKUser* user,
                                      IZoomVideoSDKRawDataPipe* pipe) override {}
```